Support agents at Callum's company drag their video window to different sizes all day, and their laptops already run several other programs. Callum wants video that follows the window without burdening the processor or requiring resize code.

The Canvas API of the Zoom Video SDK fits, going by the Zoom plugin's Windows Video SDK guide in Anthropic's knowledge-work-plugins repository. With this API the SDK renders directly into a window handle that the app supplies. The guide states that rendering this way has zero CPU overhead, that the SDK handles all optimization, and that the video scales automatically when the window is resized. Callum subscribes once:

```cpp
IZoomVideoSDKCanvas* canvas = user->GetVideoCanvas();
ZoomVideoSDKErrors err = canvas->subscribeWithView(
    hwnd,
    ZoomVideoSDKVideoAspect_PanAndScan,
    ZoomVideoSDKResolution_Auto
);
```